**I keep my Claude API key in a .env file on my laptop. Can I ship the same file to my cloud server when I deploy?**

In cloud environments, prefer encrypted secret storage over dotenv files. Your cloud provider's secret management solution can pass the Claude API key to your application through an environment variable without inadvertently sharing it. The provider's documentation explains how to add the key, and some providers offer several ways to inject environment variables securely.

On your laptop, dotenv, which keeps secrets in a local `.env` file, is workable under one condition: you must add your `.env` files to your source control ignore file, such as `.gitignore` for git. Otherwise the key can end up distributed publicly by accident.